# Six mistakes when rescuing an unfinished turn

These errors appear in Claude API clients that enable Resumable Messages (beta), where a token normally resumes a turn. The first four concern asking Claude to continue with a new `user` message because no usable token remains.

**1. Answering tool calls in the wrong place.** The `user` message opens with a `tool_result` for each `tool_use` block, skipped calls excepted. Blocks of type `server_tool_use` or `mcp_tool_use` that lack a result and aren't skipped get removed.

**2. Running tools after a refusal.** Those calls must stay unexecuted, and their `tool_result` blocks are error results.

**3. Assuming Claude sees the cut-off text.** The incomplete block is hidden from the model. Copying its text into a `text` block at the end of the `assistant` message makes it visible.

**4. Leaving a dangling `connector_text` block.** One can stay only if a tool call or a `fallback` block follows it.

**5. Ignoring the context window or the thread.** With no usable token and a full context window, shorten the conversation and start again. On a message thread, anything other than adding a `user` message requires a new create request holding the full conversation. The same remedy applies when the added message returns `thread_not_found`.

**6. Treating retries as free.** The API charges for every retry of a resuming request that it serves. Server tools can execute again, and the output is newly generated, so what a failed stream added to the display has to come off.